To learn that Claude wants a tool run, and with which arguments, check two places in the Messages API response. `stop_reason` equals `"tool_use"`, and the `content` array includes a block giving the call's `id`, the tool's `name` and its `input`. That block has the type `tool_use`, as this response excerpt shows.

```json
"content": [
  {
    "type": "tool_use",
    "id": "toolu_01T1x1fJ34qAmk2tNTrN7Up6",
    "name": "get_weather",
    "input": { "city": "San Francisco" }
  }
],
"stop_reason": "tool_use"
```